**What kinds of questions does Ceviche MCP handle?**

Ceviche MCP, which gives Claude read-only access to a team's books on the Ceviche finance operations platform, covers spend, approvals and allocations, among other things. On spend, you can ask Claude for figures by vendor, entity, project, month or quarter. On approvals, you can ask which bills are waiting on approval and who they are waiting on. On allocations, you can ask how a given bill was allocated across funds. In practice, a finance lead might ask Claude how much went to one vendor last quarter, then ask which bills are still pending and whose approval each one needs.